At T-Mobile, 70% of critical issues were being caught at the first level of review, before any customer saw them, according to an Anthropic article dated December 17, 2026. The article also reported a doubled app software release cadence and twice the delivery speed for new features in T-Life, the app for managing wireless service and accessing benefits. These results followed the rollout of T-Mobile's in-house AI development platform, NexCode.